# Design note: taking our Claude Code runner fleet to production

**Context.** We operate a Claude Code self-hosted environment, a public beta feature of Team and Enterprise plans in which runners inside our network execute cloud sessions. Our code lives on GitHub Enterprise. This note records three decisions.

**We own the image.** No pre-built runner image is available from Anthropic. We wrap the `claude` binary in an image of our own, add the toolchain our repositories call for (language runtimes, compilers, package managers and MCP sidecars), and push the result to our registry.

**One session per container.** Anthropic's deployment recipes set `--capacity 4`, the flag that caps concurrent sessions on a runner. At that value a single container hosts as many as four sessions at once from the same locked owner, which falls short of per-session container isolation. Two options close the gap before production systems are connected:

- Run the recipes at `--capacity 1`, one container for each session.
- Use on-demand runners, which have the added effect of keeping the environment secret off the hosts that run sessions.

We start with `--capacity 1`. That is also the value a recipe must use once the Anthropic git proxy is added to it.

**Clone addresses are adjusted with flags.** The control plane hands runners HTTPS repository URLs. In our case they carry the hostname we configured for the GitHub Enterprise integration on claude.ai. The runner offers two flags that rewrite such URLs ahead of the clone, `--git-host-rewrite` for the hostname and `--git-ssh-rewrite` for switching to SSH, and each can be repeated. We rely on these flags for now. Should we need full control over how code is checked out, we will move to a `checkout` lifecycle hook.